An airline-catering company let the installer create the certificate authority (CA) for Claude's link to its meal-planning tool. The install must now move to the right connection, whose admin page already lists a couple of authorities.

When the setup component of a Claude Enterprise MCP tunnel created the CA, the correct tunnel must offer two things: room for that CA under the tunnel maximums, and a setup token. The order is:

1. An Owner checks **Certificates** on the correct tunnel's page. If two other CAs there aren't revoked, revoke an unused certificate on that tunnel.
2. Ask the Owner for a setup token.
3. On Helm, store the token in the `tunnel-setup` Secret.

Deployment of the corrected domain or ID follows. Installs that supplied their own CA or server certificate use different steps, and research preview tunnels need release 3.0.0 or later.